**Onboarding memo: the agent you are inheriting reasons between its tool calls**

Welcome to the team. Our stock-checking service is a small inventory agent on the Claude API, running Claude Opus 5.5 (`claude-opus-5-5`) with thinking. Thinking is the feature that lets Claude reason through a problem before it answers. The agent works in a tool loop: Claude asks for a tool, our code runs it and returns the result, and the cycle repeats until the task is done.

Reasoning isn't confined to the start of that loop. It can occur after one tool call and before the next, so the agent can weigh a low stock count before it decides what to look up. The agent also keeps its reasoning from one turn to the next, so a follow-up question can build on what it already worked out.

Before you edit the loop, know the four matters that come with combining thinking and tools:

1. Which blocks our code sends back to the API.
2. What happens when something changes during a turn.
3. Tool choice.
4. Where in the exchange the thinking appears.

Be careful with model swaps too. Which thinking blocks from earlier turns stay in the context depends on the model, so don't assume that a replacement keeps the same ones. The bill follows that behavior: a block that stays is charged as input tokens at the length of the full thinking, and a block that the API strips or drops isn't billed.

One last detail concerns `max_tokens`. It is a hard limit on thinking and text together, every request in the loop has its own, and a value that's too low cuts off the answer.